**Q: Where does Claude for Desktop keep its MCP settings? I looked around and found nothing.**

Model Context Protocol (MCP) servers are configured in a file named `claude_desktop_config.json`. It may not exist yet, in which case you need to create it. The location depends on the operating system:

- macOS: `~/Library/Application Support/Claude/claude_desktop_config.json`
- Linux: `~/.config/Claude/claude_desktop_config.json`
- Windows (PowerShell notation): `$env:AppData\Claude\claude_desktop_config.json`

Any text editor will do. With VS Code installed, these commands open it:

```bash
# macOS
code ~/Library/Application\ Support/Claude/claude_desktop_config.json
# Linux
code ~/.config/Claude/claude_desktop_config.json
```

```powershell
code $env:AppData\Claude\claude_desktop_config.json
```

The servers that Claude for Desktop should launch go under the file's `mcpServers` key.